# Migration plan: moving spreadsheet labels into Claude project tags

A team tracks its claude.ai projects in a spreadsheet with one column per label. This plan turns each column into a tag key and each cell into a value, using the Admin API for project tags (beta, header `ce-project-tags-2026-10-09`).

**Phase 1: trim the columns.** An organization can have 64 active tag keys. The spreadsheet has 9 columns worth keeping, which fits.

**Phase 2: set up in claude.ai.** The Admin API can't create tag keys or projects, so both must exist before the script runs. Several key settings also stay with an organization owner at https://claude.ai/admin-settings/tags: choosing **Predefined values only** or **Any value**, allowing a key on chats and sessions or requiring it on new ones, and archiving or restoring keys and listed values.

**Phase 3: clean the cells.** A cell can become a value only if it passes these checks:

- It is 1–256 characters long. Spaces and commas inside it are fine, so `Sales, East` is valid.
- It has no whitespace at either end.
- It doesn't begin with `anthropic:` in any letter case.
- It holds no tabs, line breaks, other control characters or invisible characters, such as zero-width spaces or the joiners inside combined emoji.

**Phase 4: load.** Each request adds one value or names one project. Adding 400 values and tagging 900 projects takes at least 1,300 requests, all counted toward the organization's Admin API rate limit, so the job is paced with that limit in mind. All 9 keys for a project fit in one request, because a request to set tags can include up to 64 tag keys, with removals counted among them.